Since chat messages carry no authority to approve a store change, each runtime needs a control placed outside the conversation. With the Claude Agent SDK, the operator answers a confirmation prompt in the console. With the Messages API, the operator clicks a button in the merchant portal. With Claude Managed Agents, the apply tool is governed by an always-ask permission policy. These are the three approval mechanisms for staged changes, the proposed writes of the merchant agent in the open-source Claude for commerce blueprint.